"Building with Claude Code: Inside Notion's AI development workflow," an on-demand webinar on claude.com, lists four things that viewers will learn. The first is Notion's GenAI (generative AI) infrastructure priorities and how the company approaches AI development. The second is how to use Claude Code with Notion through MCP. The third is Notion's experience as a Claude Code design partner and the feedback that shaped the product. The fourth is how Notion engineers use Claude Code in their daily workflows.